**Design note: uploads in an asyncio report service**

Our service runs on asyncio and sends files to the Claude API through `AsyncAnthropic`, the async client of the Anthropic Python SDK. Files reach the service from three places, and each one maps to a form that `client.files.upload` accepts for its `file` parameter.

Reports saved on disk are passed as a `pathlib.Path`, which is a `PathLike` object. We chose this form over opening the file ourselves because the async client reads the contents of a `PathLike` instance asynchronously and does so automatically. Reports generated in memory are passed as a tuple, in the order `(filename, content, content_type)`. Data that another component has already opened is passed as it is, since a `BinaryIO` file-like object is also accepted.

Our command-line scripts use the sync `Anthropic` client. The upload interface is exactly the same on both clients, so the scripts and the service can build their `file` arguments in the same way.

```python
from pathlib import Path
import anthropic
from anthropic import AsyncAnthropic

client = AsyncAnthropic()


async def send_reports() -> None:
    try:
        await client.files.upload(file=Path("/data/report.txt"))
        await client.files.upload(
            file=("summary.txt", b"weekly totals", "text/plain"),
        )
    except anthropic.APIStatusError as error:
        print(error.status_code, error.response)
```

For rejected uploads we catch `APIStatusError`, the class that the SDK raises when the API returns an error response. We record `status_code`, which holds the status, and we consult `response`, the raw `httpx2.Response`, whenever the headers are needed.